Three product squads at a fitness-equipment maker each build coaching features on Claude Platform, and their lead wants one consistent answer, for every workspace created from now on, about whether Anthropic's staff or her own team looks at flagged cases. The Enterprise Frontier Safeguards (EFS) **Policy for new workspaces** covers this; EFS is in beta. In the Claude Console, she selects **Organization** at the top of the Data retention page, finds the policy, and uses **Who reviews flagged cases?** to require that Anthropic Human Review is on or that it is off. Existing workspaces aren't changed by the choice. In a workspace with EFS turned on, Anthropic Human Review is always off, so the organization is responsible for reviewing any Safety Cases that Anthropic sends and should decide who on the team does that.